A site owner whose data sits in Microsoft Clarity, Yandex Metrica or Bing Webmaster Tools, or in Google Analytics 4 (GA4), Search Console, Google Business Profile or PageSpeed, will find all seven of those services named under "Works with" in one Claude marketplace description. That description belongs to the plugin Windsor.ai for Web Analytics.